The gap-surfacer skill in Anthropic's regulatory-legal plugin (claude-for-legal repository) includes an owner notification step that follows the ingestion of a new gap. If Slack MCP is available and the tracker entry's `owner_slack` field is set, Claude is told to send the gap owner a Slack direct message, but only after showing the user a preview and receiving an explicit yes. After sending, Claude sets `notified: true` in the entry. If Slack MCP is not available, the status report must state that the notification was not sent and flag it for manual follow-up.